This `networking` block for a Claude Managed Agents environment uses all three opt-in fields of the deny-by-default `limited` policy:

```json
{
  "networking": {
    "type": "limited",
    "allow_package_managers": true,
    "allow_mcp_servers": true,
    "allowed_hosts": ["api.example.com"]
  }
}
```

The first flag opens package registries such as PyPI and npm. The second opens the MCP server endpoints configured on the agent. The list adds the exact host `api.example.com`. That host also becomes reachable by the `web_search` and `web_fetch` tools, since `allowed_hosts` applies to them under `limited` networking.